**Q: Migration checklist time. What in my Claude Haiku 4.5 requests should I strip before pointing them at Claude Haiku 5.5?**

Look for these in your Claude API payloads, since each is a 400 on Claude Haiku 5.5:

- An assistant prefill, where you supply the start of the assistant's turn.
- `thinking: {type: "enabled", budget_tokens: N}`.
- A `fallbacks` list, because Claude Haiku 5.5 has no server-side fallback.
- A non-default `temperature` or `top_p`, or any `top_k`. On API version `2026-10-21`, any value of the three fails.

Your old code could contain the first two without trouble, as Claude Haiku 4.5 takes prefill and `budget_tokens` on every API version. It accepts the sampling parameters only on `2023-06-01`.